A conversational kickoff is the alternative to an outcome (a rubric-graded start for one checkable deliverable) in Claude Managed Agents. It fits interactive jobs, such as a chat surface or work that a human steers in the loop. It also fits an agent that answers a stream of questions or requests, where the individual answers do not each get an outcome.